**Q: My legacy system is COBOL, yet someone told me the code-modernization plugin still needs Python installed. Is that true?**

It is. The plugin's map, extract-rules, verify and report commands use Python 3.8 or newer, and Check 2 of `modernize-preflight` looks for `python3` and its version. Without it, four things can't run: the dependency scripts, the shard builder, the proof scripts and the HTML report.

On Windows the interpreter may be called `python` or `py -3`. The preflight command says to use whichever one runs Python 3 wherever a command says `python3`. If Python is missing, Claude is told to give the platform's install one-liner.